**AI Use Case Triager and AI Impact Assessor**

The AI Use Case Triager is an agent in the `ai-governance-legal` plugin of Anthropic's Claude for Legal repository, and it classifies proposed AI use cases against the user's registry. The AI Impact Assessor, from the same plugin, runs an AIA (AI impact assessment) across the regimes in scope. The Triager's command comes first below, followed by the Assessor's:

```
/ai-governance-legal:use-case-triage
/ai-governance-legal:aia-generation
```